How can a client tell that a subagent in Claude Managed Agents (beta) has paused for a tool permission or a custom tool result? The session-level stream, known as the primary thread, carries an event like this one:

```json
{
  "type": "session.thread_status_idle",
  "id": "sevt_01ABC...",
  "session_thread_id": "sthr_01DEF...",
  "agent_name": "code-reviewer",
  "stop_reason": {
    "type": "requires_action",
    "event_ids": ["sevt_01XYZ..."]
  }
}
```

Here the agent `code-reviewer`, working in thread `sthr_01DEF...`, has one pending event, `sevt_01XYZ...`. The signal to look for is a `session.thread_status_idle` event whose `stop_reason` has the type `requires_action`.